An `injection failed` reason saying that no identity token was issued, or that the connection isn't available in this channel, tells a Claude Tag admin to check whether the federated connection applies to the new channel. The same check fits when the admin's rule doesn't list exact agent subjects. The admin also looks at whether the channel has guests or is shared, a case with its own troubleshooting. If the connection does apply and Claude still gets a 401 or 403, the next check is whether Claude's requests arrive with no token.